A consulting firm already screens employees' typed prompts to Claude, but consultants also drag slide decks and spreadsheets into claude.ai. The developer who maintains the screening service sees at most some metadata and extracted text, and wants a decision on the upload itself.

File checks, a beta part of Inference hooks for Claude Enterprise organizations, check files that members upload on claude.ai. Inference hooks send content to the organization's AI security server, an HTTPS service that returns allow or deny. With **Check files** on, a `file` event fires for a covered file before it is stored. The server sees the file's details, and the whole file if an Owner turns on **Send file content**.

Coverage is partial: file checks apply to only some uploads on claude.ai, and they don't cover every way content reaches Claude. They run on Anthropic's servers.